Claude Design, Anthropic's product for building visuals with Claude, includes an admin role for larger teams. An admin can approve one standard design system and lock down edits. The team is then locked to that single approved system, which Anthropic says helps keep designs on brand no matter who the user is and lets the work match company guidelines.